Six tools make up the tool list of an air cargo plugin in the Claude marketplace. Three of them have "shipment" in their names: `track_shipment`, `subscribe_shipment` and `unsubscribe_shipment`. The remaining three are `search_rates`, `airline_contact` and `gha_information`. All six appear on the marketplace listing for CargoAi.